Adding up the cost from every `ResultMessage` in a Python Agent SDK streaming input session counts early turns more than once. The most recent result is the one to keep, because its totals accumulate over all turns so far. If the call resumed a session, they also include the amounts restored from the session's previous calls. The two fields that accumulate this way are `total_cost_usd` and `model_usage`.

```python
def session_totals(results):  # ResultMessage objects, in order
    latest = results[-1]
    return latest.total_cost_usd, latest.model_usage
```